How many cloud projects can point at one Anthropic organization? A logistics company hit this question while rolling out a shipment-status assistant region by region, with a separate Google Cloud project for each country. Every project sends user profile IDs, which identify the shipper behind a request, to Claude Models on Google Cloud (Google managed). Each project must first be linked to the Anthropic organization that creates those profiles.

The Verification Portal limits how many accounts or projects you can link. To link more, the company contacts its Anthropic account team.

An engineer suggested spinning up a second organization to hold the overflow. If the company also serves shippers on the Claude API, every user profile belongs in the organization that serves them there, so each shipper keeps one profile and one ID. After linking projects, the company also tells the account team which ones it linked.